**Critical severity in the ib-check-deck skill**

Critical is the highest of three severity levels in the ib-check-deck skill, part of the Pitch Agent plugin in Anthropic's anthropics/financial-services repository. An issue at this level must be fixed before client delivery. The skill's classification lists four kinds of Critical issue in a presentation: number mismatches across slides, calculation errors, factual inaccuracies (names, titles, dates), and data contradicting the narrative.